A Bundle target attaches a Claude Tag Bundle to a Slack channel or workspace, and Terraform manages it with the `anthropic_beta_claude_tag_bundle_target` resource. The Anthropic provider has no resource that creates the Bundle itself, and none that connects a Slack workspace to Claude Tag. Both of those tasks can be done in claude.ai. The Claude Tag API is in beta, and only Claude Enterprise organizations have access to it.